A team lead wants colleagues across the office network to use the research assistant he has been running on his own machine. Before opening it up, he asks where the app decides who a visitor is.

That decision happens in `src/bot.ts` of the Chat SDK × Claude Managed Agents quickstart (`managed-agents/chat-sdk` in anthropics/claude-quickstarts). The file contains the instance of Vercel's Chat SDK, the web adapter that connects it to the browser, the message handler, and `getUser`, the app's auth boundary.

The demo `getUser` trusts every caller, which is why the server binds to loopback (`127.0.0.1`) by default. He must replace it with his real session lookup first, and only then set `HOST=0.0.0.0` and run `npm start`. The part of `skill.md` titled "getUser is the security boundary" covers this. Swapping a few lines in the same `src/bot.ts` also moves the analyst to another chat surface.